Kwame is taking over infrastructure from an engineer who moved to another team. The handover note says only that a key for signing requests was set up at some point. He wants to know which key it was, what algorithm it uses and whether it started out usable.

The Claude Compliance API logs `platform_signing_key_created` when a new request-signing key is registered for the organization. Kwame filters the activity feed for that type:

```
GET /v1/compliance/activities?activity_types[]=platform_signing_key_created
```

Four fields answer his questions. `signing_key_id` is the tagged ID of the created key. `algorithm` is the signing algorithm, such as `ecdsa-p256-sha256`. `key_backing_type` is either `IN_MEMORY` or `CLOUD_KMS`. `status` is `ACTIVE` or `PENDING`, and it is the key's initial status, so it describes the key at registration rather than its state today.